**Q: I figured the `claude_meetings` product value in our Claude Enterprise cost report captures everything Claude Meetings costs us. Is that safe to assume?**

It isn't. In the legacy per-user cost report (`GET /v1/organizations/analytics/user_cost_report`), `claude_meetings` is work that Claude Meetings runs for the organization rather than for a user account. Some of that work is reported under `claude_code` instead, including work from before the organization's reports began to show `claude_meetings`.

Other Claude Meetings usage, such as Claude using a member's connectors in a meeting, is reported as that member's own usage and not under `claude_meetings`. The `product` field is populated only when it is in `group_by[]`, and the endpoint needs a Claude Enterprise plan plus an API key with the `read:analytics` scope.